**Do `TopK` and `TopP` on `ChatOptions` still reach Claude after moving to `Anthropic` 13.0.0?**

*I assumed the adapter passes along whatever sampling options I set.*

That assumption no longer holds. Version 13 of the Anthropic C# SDK, the first to use Claude API version `2026-10-21`, changed the `IChatClient` adapters, the objects you get from `AsIChatClient()`. They now ignore three sampling options:

- `ChatOptions.Temperature`
- `ChatOptions.TopK`
- `ChatOptions.TopP`

Whatever values your code assigns to those properties have no effect on calls made through the adapter. During the upgrade, search for these three names wherever you build `ChatOptions` for Claude, and review any logic that counts on them, such as a settings screen that lets users adjust temperature.